"AI impact" is the phrase for the focus that Canva was moving toward, away from "AI everywhere," when Anthropic's customer story about the company described its plans. The purpose of the shift was to better quantify the productivity gains and business benefits of Canva's AI investments. Canva, a design and collaboration platform with over 5,000 employees, had given its teams Claude for Work.